**Small `max_tokens`, huge output. Does resuming still get there?**

*We keep `max_tokens` modest on the Claude API. I figured Resumable Messages give exactly one continuation, which wouldn't be enough for a book-length answer.*

A turn isn't limited to one continuation. In Resumable Messages (beta, header `resumption-2026-10-08`), the request that resumes a turn can itself pause and return a fresh resumption token. When the output is large compared to `max_tokens`, or compared to what fits within the server timeout, one turn can take several resuming requests. With your modest `max_tokens`, plan for a chain: add the new complete blocks, send the newest token, and repeat until `stop_reason` is `end_turn`.